Until now, Claude could only read orders at a custom bicycle frame workshop. The developer asks for write access by changing one permission string on the stored login, and the call fails with `400` and `credential_auth_required`.

The Claude Tag API, a beta for Claude Enterprise organizations only, demands the secret on two kinds of credential update. One kind changes a setting in `auth`, such as `scope` or `token_endpoint`. The other lets the credential match requests that it didn't match before, for example by adding or replacing a host. The workshop changed `scope` on an `oauth2_jwt_bearer` credential, so the update must include `private_key`:

```json
{
  "auth": {
    "type": "oauth2_jwt_bearer",
    "scope": "orders.write",
    "private_key": "PEM_TEXT"
  }
}
```

The key that arrives with the update replaces the stored one.